To explain how an API, a database table and a new background worker talk to each other, a backend architect needs a small boxes-and-arrows view in her plan. The html-plan plugin (anthropics/claude-plugins-community) has `doc-flow`, a block for parts and how they connect, meant for cases where none of its main blocks fits. It is limited to 12 nodes or fewer, in 2–3 columns.

```html
<doc-flow caption="Two stores feed one function.">
<script type="text/plain">
api  = API / routes.ts
db   = scheduled_messages [db]
+ wk = Worker / worker.ts [green]
| api | db |
| . | wk |
api -> db : insert
wk -> db : claim
</script>
</doc-flow>
```

The text has three kinds of line. Lines with `=` define nodes, and a leading `+` marks one as added or proposed. Lines such as `| api | db |` lay the nodes out in grid rows. Lines such as `api -> db : insert` draw labelled arrows.